**Choosing how broadly to catch Claude API failures in Java**

For a single handler covering error responses, stream error events and connection problems from the Claude API, a Java program using the Anthropic SDK catches `AnthropicException`. To separate network trouble (connection failures, client timeouts, mid-stream drops), catch `AnthropicIoException`. Errors that the API itself sends, whether as a response or as a stream event, fall under `AnthropicServiceException`, and stream error events alone are `SseException`. When you read the error's code or type, expect an `Optional` from both `errorCode()` and `type()`.

```java
try {
    // call the Claude API
} catch (com.anthropic.errors.AnthropicIoException e) {
    // network trouble
} catch (com.anthropic.errors.AnthropicException e) {
    // the remaining errors
}
```